Rewriting the history is the wrong response when a Claude API request fails with a 400 right after a change of model and the error complains about one configuration field. Keep the same `messages`, and adjust the request so that its settings and message shapes are acceptable to all models the conversation may visit. The clue is in the error text: if it names `thinking`, the target model refused that configuration during request validation, and no thinking block failed a binding check.